**From kotlinx.serialization JSON to Anthropic SDK JSON**

Two JSON types meet in a Kotlin Model Context Protocol (MCP) client that talks to Claude: a tool's schema properties arrive as a kotlinx.serialization `JsonObject`, and the Anthropic tool definition is filled with a `JsonValue`. Jackson bridges them in three steps: create an `ObjectMapper`, read the object's string form into a node, and wrap that node. In the example client for MCP protocol version 2025-11-25, these steps live in an extension function named `toJsonValue()`.

```kotlin
private fun JsonObject.toJsonValue(): JsonValue {
    val mapper = ObjectMapper()
    val node = mapper.readTree(this.toString())
    return JsonValue.fromJsonNode(node)
}
```